Hiro created his first agent with the shortest possible tool list, a single entry reading `{"type": "agent_toolset_20260401"}`. He named no defaults, and now he would like to see what baseline settings the built-in tools ended up with.

The response to his request holds the answer. In Managed Agents, in beta on the Claude API (`POST /v1/agents` with the header `anthropic-beta: managed-agents-2026-04-01`), the returned `agent_toolset_20260401` entry includes `default_config`, the resolved default configuration for agent tools. It has two fields: a boolean `enabled` and a `permission_policy`, which is one of `BetaManagedAgentsAlwaysAllowPolicy`, `BetaManagedAgentsAlwaysAskPolicy` or `BetaManagedAgentsAutoPolicy`. Settings for individual tools such as `bash` or `grep` are listed separately in the `configs` array.

```bash
jq '.tools[] | select(.type == "agent_toolset_20260401") | .default_config' agent.json
```